A platform engineer at an asset manager runs Claude behind the firm's own workflow engine, and some jobs need to finish with a slide deck or a spreadsheet file. She looks for the command that makes these files and can't find one.

In Anthropic's Claude for Financial Services repository, the answer is a pair of skills in the financial-analysis plugin. The pptx-author skill produces a `.pptx` file headlessly, and the xlsx-author skill produces a `.xlsx` file headlessly. Both are listed for Managed Agent mode, which is the repository's deployment route through the Claude Managed Agents API, the alternative to installing the content as a Claude Cowork plugin.

Her search came up empty because neither pptx-author nor xlsx-author has a slash command. They are skills, which Claude draws on automatically when relevant.